**The sandbox does not cover hook scripts**

Dmitri, a site reliability engineer, is reviewing a plan that says sessions need no further isolation because Claude's shell commands are sandboxed. The plan also installs a script that runs git against the checkout whenever a turn ends.

That script is `stop-hook-nudge.sh`, the reference Stop hook for Claude Code self-hosted environments (public beta on Team and Enterprise plans). Hooks run outside Claude Code's Bash sandbox, and a checkout's git settings can name a program for git to start. The current script skips some of those git features by wrapping its calls:

```sh
git() { command git -c core.fsmonitor= -c core.hooksPath=/dev/null "$@"; }
```

It doesn't skip them all. Dmitri should reject the plan's assumption: operators shouldn't count on the sandbox alone, and need to isolate sessions by hardening the deployment that the runners live in.